Some overnight tasks, such as sending a daily digest, should happen exactly once per day. For those, a Claude Managed Agents (beta) scheduled deployment should either use UTC or avoid the local window between 1 AM and 3 AM. The reason is daylight saving time: an hour that the clock jumps over in spring never triggers a run, and a time that the clock passes through twice in the fall triggers two. This is the DST side of literal wall-clock matching, the rule that deployment cron schedules use.